**Four assumptions to drop when writing Claude API requests in C#**

Developers who guess at names in Anthropic's official C# SDK for the Claude API tend to make the same wrong guesses. Each one is listed here with its correction.

*Assumption: system prompts have a dedicated block class.* They don't. `SystemTextBlockParam` is not a type in the SDK. The request's `System` property has the type `MessageCreateParamsSystem?`, a union that holds either a `string` or a `List<TextBlockParam>`, so a system prompt written as blocks uses plain `TextBlockParam` objects.

*Assumption: effort sits beside `Model` and `MaxTokens`.* Effort, a setting for cost-quality control, is nested one level down, and `MessageCreateParams` has no top-level property for it. The working form is `OutputConfig = new OutputConfig { Effort = Effort.High }`. The levels are `Effort.Low`, `Effort.Medium`, `Effort.High` and `Effort.Max`.

*Assumption: a base64 PDF needs its media type spelled out.* `Base64PdfSource`, the source type for a PDF encoded as a base64 string, sets `MediaType` to `"application/pdf"` and `Type` to `"base64"` on its own. Writing `new Base64PdfSource { Data = base64String }` is enough.

*Assumption: fast mode means switching to the beta client.* The ordinary `client.Messages.Create` method handles it. The switch is the `Speed` property of `MessageCreateParams`, shown here with `claude-opus-5-5`:

```csharp
var response = await client.Messages.Create(new MessageCreateParams {
    Model = "claude-opus-5-5", MaxTokens = 4096,
    Speed = Speed.Fast,
    Messages = [new UserMessageParam { Content = "Suggest a name for a hiking club" }],
});
```

The types in this call come from the non-beta namespace `Anthropic.Models.Messages`.